Hannah is connecting an in-house helpdesk client to a Model Context Protocol (MCP) server run by another team. Most calls succeed, but one tool comes back with code `-32021`, and she suspects a bug in the server.

The code stands for `MissingRequiredClientCapabilityError`. In MCP protocol version `2026-07-28`, each request declares the client's capabilities in the `_meta` field `io.modelcontextprotocol/clientCapabilities`. If the server needs a capability that the request did not declare, such as elicitation, it returns this error and names the missing capabilities. Hannah reads those names, then inspects the request's `_meta` and the `server/discover` response to verify that both sides declared what she expected. Leaving out the `clientCapabilities` field altogether produces a different error, `-32602` (Invalid params).